On a Monday, the manager of an appliance repair service reads her morning brief, sees no open work orders, and plans a quiet day. The queue is actually full, and the link to her job system has stopped working without saying so. The build-connector skill in Anthropic's Small Business plugin lists this as a gotcha named silent failure: a connector that stops working without announcing it produces confidently wrong output, and the owner believes it. Returning an empty result when the fetch fails is the bad pattern. The skill tells Claude to distinguish "no records" from "could not fetch" and to surface the second:

```
Work orders: unavailable — ServiceTrade returned an auth error. This is a
connector problem, not an empty queue.
```